**Change proposal: extend Claude API access to a second SPIRE trust domain**

*Background.* Workloads in `prod.example.com` already reach the Claude API through Workload Identity Federation, exchanging JWT-SVIDs (SPIFFE's signed identity tokens) for Anthropic access tokens. The `staging.example.com` trust domain now needs access for two namespaces, `inference` and `batch`.

*Issuer.* The production federation issuer cannot be reused. A SPIRE trust domain has signing keys and an OIDC Discovery Provider of its own, so staging gets a separate issuer:

```json
{
  "name": "spire-staging",
  "issuer_url": "https://oidc-discovery.staging.example.com",
  "jwks": { "type": "discovery" }
}
```

Rules that match staging SPIFFE IDs are bound to this issuer through `issuer_id`, because it owns those IDs.

*Rules.* Two federation rules and two Anthropic service accounts will be created, one pair per namespace. Widening a single rule's `subject_prefix` to span both namespaces was rejected.

*Path scheme.* SPIFFE ID paths are chosen by operators, so the prefixes follow staging's registration entries. Staging uses the default of the `ClusterSPIFFEID` resource in spire-controller-manager, `spiffe://<trust-domain>/ns/<namespace>/sa/<service-account>`. If VM or bare-metal workloads join later, a common scheme for them is `spiffe://<trust-domain>/host/<hostname>/<service>`, which these prefixes would not match.

*Main risk.* On the SPIRE side, exchanges most often fail because SPIRE Server's `jwt_issuer` setting and the registered issuer URL disagree. Staging's `jwt_issuer` must therefore equal `https://oidc-discovery.staging.example.com`.

*Acceptance.* The change is done when an exchange from each namespace returns an `access_token` that begins with `sk-ant-oat01-`. Should a `401` `authentication_error` with the message `Authentication failed` come back, the response itself will not explain why. The deny reason is listed on the Claude Console's authentication history page, `platform.claude.com/keys/workload-identity?tab=history`.